A customer's silence is never grounds for the Claude for Manufacturing plugin to end an RFQ (request for quotation) inquiry. Cancelling, declining, closing and no-bidding on account of a missing reply are all ruled out. What changes is only how visible the inquiry is: it is shown to the estimator as stale, still open, keeping its provisional bid/no-bid score and its unanswered questions. What to do next is left to the estimator. The plugin's `customer-inquiry-intake` skill sets this rule.